A paragraph cut from a long handbook may make little sense apart from the rest of the text. Contextualized chunk embeddings from Voyage AI address this: each chunk's vector carries full document context, and nobody has to attach metadata by hand. Input is capped at 32,000 tokens in total across all inputs unless `enable_auto_chunking` is `true`, which allows up to 120,000. The current model, optimized for general-purpose and multilingual retrieval quality, is `voyage-context-4`; `voyage-context-3` is its previous generation.